**Glossary: five terms for holding a Claude API prompt cache through a pause**

**Cached prefix.** The repeated opening part of a prompt, which the Claude API writes to the prompt cache once and later requests read back. Reads and writes have their own prices, and the read price differs by model.

**Cache duration.** How long the prefix stays cached: 5 minutes or 1 hour. A 1-hour write costs more than a 5-minute write.

**Keep-alive request.** A request that resends the unchanged prefix with `max_tokens: 0` so that a 5-minute cache outlasts a pause. Anthropic's tests sent one every 4 minutes, measured from the start of the previous request. In the August 26, 2026 runs on Claude Fable 5.1, every keep-alive request that was answered refreshed the cache, and its response reported no output tokens; the runs of August 23 had used `max_tokens: 1`. A lost request can let the cache expire. On Claude Fable 5.2, whenever the test client stopped waiting for one, the following keep-alive request wrote the prefix again.

**Write premium.** The extra amount paid for a 1-hour write over a 5-minute write. Claude Fable 5.1 prices a cache read at 0.025x its input price while its writes keep the standard multipliers, so re-reading the prefix is cheap and the premium is the larger bill. The measured exception was 45-minute pauses, where the keep-alive requests together cost more than the premium.

**Break-even.** The share of paused turns at which the plain 5-minute cache and the 1-hour cache cost the same. For Claude Fable 5.1 it was 3.1% of turns, measured August 23 and 26, 2026 on a 20-issue triage job with `max_tokens` at 4,096. Costs came from the `usage` fields of each response, at list prices.